A brewery's planning agent was built on an older team configuration, where the model it consults mid-turn sat in the same list as its helpers. While rewriting the configuration, the developer is about to paste the whole list across.

One entry has to move. On the `multiagent_20261001` type of Claude Managed Agents (beta), `{"type": "advisor"}` never goes in `subagents.predefined_agents`, the roster. The advisor is configured only through the block's own `advisor` member (Python):

```python
multiagent={
    "type": "multiagent_20261001",
    "subagents": {"type": "enabled", "predefined_agents": [...]},  # helpers only
    "workflows": {"type": "enabled"},
    "advisor": {"type": "enabled", "model": ...},
}
```

Dropping the entry without adding the member leaves the agent with no advisor, because `advisor` defaults to disabled when omitted. On Amazon Bedrock, only the `coordinator` type is accepted and advisor models are not available.